Each time someone edits the prompt in her team's Claude app, Hana runs the test script on her laptop and pastes the score into the pull request by hand. She'd like her build system to do it.

What she needs is a CI (continuous integration) workflow for a smoke eval, a small subset of the eval cases that finishes while you wait. It runs on each pull request and does four tasks, in this order:

1. Run the eval script and save what it returns as JSON.
2. Score those results against the threshold, the lowest passing score.
3. Comment on the pull request with the results.
4. Fail the check if the score is below the threshold.

GitHub Actions works for this, and it is what Claude Academy's example uses. Hana isn't tied to it, since any CI system able to run her eval script can do the same four tasks.